A startup runs a code-refactoring agent on the Claude API and wants to cut its cost while migrating to a newer model generation. Its transcripts show long outputs and many back-and-forth turns per job, and a trial of the old model at a different effort changed results noticeably. The engineers can afford repeated eval runs on only a few configurations.

These readings are the round-0 diagnostic, the profile taken before a model × effort search begins. An output-heavy, multi-turn, effort-sensitive workload should expect its winner near the top rows' low cells: the most capable model tiers in the grid, at low effort. A stronger model tends to spend fewer tokens on the same task, so it can win on cost as well as score. The team should budget its repeats on those cells and let its own eval verify the pattern.